**Is `anthropic-version` mandatory when revoking a Claude API key?**

I've always treated that header as required, and our internal request linter rejects calls without it. Does the key revocation call need it too, and what value would I send?

**Answer:** On the Claude API's Revoke API Key endpoint (`POST /v1/organizations/api_keys/{api_key_id}/revoke`), `anthropic-version` is an optional string header, so it isn't required for this call. You can still send it to satisfy your linter. This example request uses the value `2026-10-21`:

```bash
curl https://api.anthropic.com/v1/organizations/api_keys/$API_KEY_ID/revoke \
    -X POST \
    -H 'Content-Length: 0' \
    -H 'anthropic-version: 2026-10-21' \
    -H "Authorization: Bearer $ANTHROPIC_API_KEY"
```

Be careful when testing the header this way: the call revokes the key named by `$API_KEY_ID` permanently, and that can't be undone.